**Q: Streaming a thread's events in the Claude API's beta sessions API: same `/events` path as listing them?**

No, streaming has a separate path. The Stream Session Thread Events endpoint ends in `/stream`, attached directly after the thread ID:

```
GET /v1/sessions/{session_id}/threads/{thread_id}/stream
```

The `/events` path belongs to List Session Thread Events:

```
GET /v1/sessions/{session_id}/threads/{thread_id}/events
```

Both are GET requests, and both take a session ID and a thread ID in the URL, so the last segment is what tells them apart. The word `events` does not appear in the streaming path at all, despite the endpoint's name. To stream a session thread's events, end the URL with `/{thread_id}/stream`.